**Filling in a support matrix. Token counting, Claude Mythos 5.2, Amazon Bedrock: yes or no?**

Write "unconfirmed" in that cell. For Claude Mythos 5.2 on Amazon Bedrock, and equally for Claude Fable 5.2, token counting has been verified neither as working nor as unsupported. A "yes" would overstate things: token counting is GA on Bedrock as a platform, but these two models are served only on the `bedrock-runtime` endpoint, so the platform-wide status doesn't settle their case. A "no" would be just as unfounded, since "not supported" is a different status from "unconfirmed". If your matrix allows only two values, add a third for features that were not verified either way.